Which Slack channels the holders of an RBAC role may configure on the delegated Claude-in-Slack channel-manage surface depends on a list that an org owner or admin maintains. Removing the assignment leaves the role granting zero channels, and the Compliance API feed (GET `/v1/compliance/activities`) logs that removal as `ccr_role_channel_assignment_deleted`. Setting the list, or replacing it with another, is logged under the type `ccr_role_channel_assignment_updated`.